`permissions.workingDirectoriesExclude` joined the `Settings` type of the Claude Agent SDK for TypeScript in version 0.3.329. It holds paths that the working-directory read and write blocks treat as outside the working directory. Where it is set matters: the value is read only from `--settings` and from settings that the host sends.